**What should I actually cache in a Claude prompt, and where does it go?**

*Hi! I've just discovered prompt caching on the Claude API and I'm tempted to cache everything. My prompts have instructions, product background, tools and the user's question. How should I arrange them?*

Cache the parts that are stable and reused: system instructions, background information, large contexts, and tool definitions you send frequently. Prompt caching reuses a prefix, meaning the opening stretch of the prompt, so put that material at the beginning for the best performance. The user's question varies and follows it.

Then measure. Analyze your cache hit rates regularly and adjust the strategy when needed. The response's `usage` object reports `cache_read_input_tokens` for tokens retrieved from the cache and `cache_creation_input_tokens` for tokens written to it.